Maximum availability through dynamic cross-region routing in Claude in Amazon Bedrock depends on which model you call. Four Opus models qualify: Claude Opus 4.7, 4.8, 5, and 5.5. Two Sonnet models qualify, Claude Sonnet 5 and 5.5, along with two Haiku models, Claude Haiku 4.5 and 5.5. Claude Fable 5 and Claude Fable 5.1 complete the group. These ten models can be reached through the global endpoint.